`diagnostics.cache_miss_reason` is a field of the Message that the Claude Messages API (`POST /v1/messages`) returns. It explains why the prompt cache could not fully reuse the prefix of an earlier request, the one identified by `diagnostics.previous_message_id`. The object's `type` takes one of six values: `model_changed`, `system_changed`, `tools_changed`, `messages_changed`, `previous_message_not_found` or `unavailable`. A `null` value for `cache_miss_reason` means the diagnosis is still pending, because the response was serialized before the background comparison finished.